**Q: How do I turn on spending caps in the Claude apps gateway?**

Add the `admin:` block to `gateway.yaml` and restart the gateway. After the restart, it serves an admin API at `/v1/organizations/spend_limits` and enforces caps live on inference requests.

To create a cap or update an existing one, send a `POST` request to that endpoint with three fields, `{scope, amount, period}`. The `scope` says who the cap applies to, `amount` is a whole-number string of USD cents (or `null` for unlimited), and `period` is `daily`, `weekly`, or `monthly`. This body sets a default of $500 a month for every developer:

```json
{"scope": {"type": "organization"}, "amount": "50000", "period": "monthly"}
```